**Two failures on a new laptop**

Omar copied his Claude Code setup to a new laptop, including two scripts that run automatically around tool calls. One now reports "jq: command not found" in the transcript. The other, `my-hook.sh`, doesn't run at all.

Both scripts are hooks, user-defined shell commands that Claude Code runs at specific points in its lifecycle, and each symptom has its own fix.

The first script calls `jq` to parse the JSON event data that a command hook receives on stdin, and `jq` can't be found on the new machine. Omar can install `jq`, or he can use Python or Node.js for the JSON parsing instead.

For the second script, which isn't running at all, he should make the file executable:

```bash
chmod +x ./my-hook.sh
```